Code in a Claude Managed Agents (beta) sandbox may read an environment variable, see an opaque placeholder, send it in a request, and still authenticate successfully. The secret is swapped in as the request exits the sandbox, provided the destination is one of the hosts allowed for that credential. Requests to other hosts get no substitution. This is how the `environment_variable` type of vault credential works.